Running the Level 2 indexing step a second time does not re-embed the documents in the Claude Cookbook's July 2, 2024 guide to RAG (retrieval augmented generation). The Python code prefers what is in memory, falls back to a saved pickle file on disk, and reads the JSON data file and contacts Voyage AI only as a last resort. When the pickle file is present, the message "Loading vector database from disk." appears, `load_db()` runs, and the data file is never opened. This order of checks is implemented in `SummaryIndexedVectorDB.load_data(data_file)`.